**Changing `claudeCode.newLook` in VS Code**

`claudeCode.newLook` turns the New Look design of the Claude Code VS Code extension's chat panel and sessions list on or off. With extension version 2.1.333 or later:

1. Search VS Code's settings for `claudeCode.newLook` and select the **User** tab.
2. Check or uncheck the box.
3. Run **Developer: Reload Window** from the Command Palette in each open window.

Before v2.1.335 there was no checkbox. The setting was a dropdown offering **On** (`true`) and **Off** (`false`).